**Q: I heard that hiding Claude's thinking lets the answer skip the line. True?**

False. When the model thinks first on a Claude API request, the first usable output, meaning the first text or the start of a tool call, arrives only once that thinking is done. This holds whatever the display setting is.

The gap can be large: time to first visible output can be many seconds later than time to first token, which stops at the first token of any kind, thinking included. Changing the display setting also carries a risk of its own, because a display setting can delay the first text. Measure before and after rather than assuming it is harmless.